**A success message for an MCP change that was never verified**

On older Claude Code builds, a success message from adding or removing a Model Context Protocol (MCP) server didn't prove that the edit had been verified. The commands `claude mcp add`, `claude mcp add-json`, and `claude mcp remove` announced success even in cases where Claude Code couldn't confirm the change to `~/.claude.json`, the file that holds `user` and `local` scope servers. This behavior applied to versions before v2.1.283.